A liveness alert built on `workers_polling` can fire even while your hand-written worker is polling a self-hosted Claude Managed Agents (beta) environment. The field (`workersPolling` in Java and PHP, `WorkersPolling` in C# and Go) skips any worker whose poll requests lack one particular header, so a reading of 0 can come from a missing header. Inspect the worker's poll requests and confirm that they carry `Anthropic-Worker-ID`.